Omar's patch to Anthropic's C# SDK makes a small change that is, strictly speaking, incompatible for a few callers. He wants to be honest about it and is about to flag the commit as breaking.

In the anthropic-sdk-csharp repository that flag has a release consequence. A `!` or a `BREAKING CHANGE:` footer in a commit makes release-please cut a major version of the `Anthropic` package, or a minor version for the pre-1.0 platform packages. The repository's CLAUDE.md guide says major bumps are rare and are a maintainer call, and that a small, technically-breaking change doesn't warrant one. Omar therefore leaves out both the `!` and the footer, and describes the compatibility impact in the pull request instead.